On Claude Platform, a workspace with a customer-managed encryption key (CMEK) keeps that key for good, so changing keys means changing workspaces. CMEK is the arrangement in which your own key management service holds the key that protects your data. To use a different key, create a new workspace with that key and move your traffic to it. To stop using CMEK, create the new workspace with no key and move your traffic there.